Mei set a Google Cloud KMS key for a region an hour ago, for Claude on Google Cloud's Agent Platform, and she wants to know whether the region has started using it.

She reads the Claude API's beta Google-managed project data controls with `GET /v1/organizations/providers/google/projects/{project_number}/data_controls` and the header `anthropic-beta: google-managed-data-controls-2026-09-01`. When the `cmek` (customer-managed encryption key) control is `enabled`, its `status` map gives each region one of five types:

- `not_configured`: no key is set.
- `pending`: the region is validating the key, or the key passed and the region has not started to apply it. `error` gives the reason the latest validation attempt failed, or `null` if none has.
- `active`: the key passed validation and the region applies it.
- `failed`: the region stopped retrying validation before the key passed.
- `suspended`: Anthropic withdrew or paused approval of customer-managed keys for the project.

Mei waits for `active`.